Four headings organize a product update written for customers: "What's new," "Coming soon," "Known issues" and "Feedback." Under the first, each feature gets its benefit in customer terms and a note on how to use it. The second gives expected timing and why the feature matters. The third reports each issue's status, with a workaround if one is available, and the last tells readers how to share feedback or request features. This layout comes from the stakeholder-update skill in Anthropic's product-management plugin, which says customers care about what is new, what is coming, how they benefit and how to get started.